A seasonal campaign has ended, and Rafael, a marketing technologist, plans to shelve the agent's saved notes now and bring them back for next year's sessions.

He should hold off. The Anthropic Terraform provider's documentation for the `anthropic_beta_memory_stores` data source (public beta) says that archiving a memory store can't be undone. Once a store is archived, it can't be attached to new sessions, its memories can't be created or updated, and the store itself can't be updated. Some actions remain available: its memories can still be read and deleted, their versions can be redacted, and the store can be deleted.

For Rafael, archiving would rule out attaching the store to next year's sessions, so he leaves it unarchived. The data source shows each store's state in `archived_at`, which stays `null` until the store is archived.